Roughly 45,000 data points sit in each Parquet file of the tech-news-embeddings dataset, the article collection behind the chatbot in the Claude Cookbook's Python tutorial on retrieval-augmented generation (RAG) with MongoDB, dated March 6, 2024. The notebook works with only a subset: the URLs in the list `parquet_files` are downloaded using the Hugging Face token `hf_token`, grouped into one pandas DataFrame, and assigned to `combined_df`.

```python
combined_df = download_and_combine_parquet_files(parquet_files, hf_token)
```